An average of 7.6 years, as many as eight physicians, and two to three misdiagnoses: studies have found that this is what reaching a correct diagnosis takes for a rare condition in the U.S. These findings are cited in Anthropic's customer case study on Juno, a company whose Claude-based health assistant for people with chronic illness has diagnosis as its larger goal.